Three supplier catalogs need to be reachable before a florist network's spring ordering begins, yet the request that opens them is refused because of an existing company block on one host. The developer wants a checklist for the on-call runbook.

In the Claude Tag API (beta, Claude Enterprise organizations only), rules that allow or block hosts are a Bundle's domain entries. When an allow request for one returns `credential_host_restricted`, a block entry that the API can't change covers a requested host. The runbook needs three lines:

1. If Claude can do without that supplier, send the request again without the blocked host.
2. If the host is needed, change the block entry in claude.ai.
3. If claude.ai doesn't list the block entry, ask the organization's Anthropic account team.